**Download buttons that don't deliver a file**

A save button on a Claude Code artifact won't work if it points at a `blob:` or `data:` URL, or otherwise begins the download from the page itself. Every such self-started download is blocked by the artifact viewer on claude.ai. The supported route for handing a viewer a generated file, such as a CSV, is the downloads capability, so have Claude rebuild the buttons to use it. Artifacts are the interactive pages published from a Claude Code session on Pro, Max, Ultra, Team, and Enterprise plans.